Yuki operates a meeting-summary service for a design consultancy. She wants it to notice dead connections to Zoom faster, so she tries pinging every second. She also wonders how long the service should wait when a meeting starts late.

The RTMS (Real-Time Media Streams) bot guide in the partner-built Zoom plugin, in Anthropic's anthropics/knowledge-work-plugins repository, has defaults for both. A keep-alive ping goes out every 5 seconds (`keepalive_interval_ms: 5000`), and a pong reply is expected within 15 seconds (`keepalive_timeout_ms: 15000`). The minimum interval is 3 seconds, and the configuration code enforces it:

```javascript
keepalive_interval_ms: 
    Math.max(parseInt(process.env.RTMS_KEEPALIVE_INTERVAL_MS) || 5000, 3000),
```

Yuki's value of 1000 would therefore become 3000. For late meetings, the relevant setting is `webhook_wait_timeout_ms: 300000`, under which the bot waits up to 5 minutes for the webhook by default. The guide suggests increasing it when meetings may start late.